A product that wants its customers' own Claude organizations to pay for Claude usage can pick a model from two version ranges. Among 4.x versions, the choices are `claude-haiku-4-5-20251001`, `claude-opus-4-5-20251101`, `claude-sonnet-4-6`, `claude-opus-4-6`, `claude-opus-4-7`, and `claude-opus-4-8`. Among 5.x versions, they are `claude-haiku-5-5`, `claude-sonnet-5`, `claude-sonnet-5-5`, `claude-sonnet-5-6`, `claude-opus-5`, `claude-opus-5-5`, `claude-opus-5-6`, `claude-mythos-5`, `claude-fable-5`, `claude-mythos-5-1`, `claude-fable-5-1`, `claude-mythos-5-2`, and `claude-fable-5-2`. One more, `claude-mythos-preview`, is also accepted. Together these make up the supported models for Linked billing, which is in beta on the Claude API.